**Checking edited Markdown before a commit in a Redocly project**

Markdown files that Claude has just written or edited should go through this command before they are committed:

```
redocly recheck
```

The step covers the touched files, and it applies in projects where `redocly.yaml` lists a `recheck/*` preset under `extends` or contains a `recheck` block. Claude gets this instruction from `recheck-lint`, one of the skills in the Redocly plugin listed in the Claude marketplace.